**Seven conditions for `privileged`**

`privileged` is the `reach` value that the Claude Enterprise Plugins API gives a plugin version that is not `remote` and has any of these:

- a hook of any type
- a monitor
- an LSP (Language Server Protocol) server
- a workflow
- settings applied to the member's app
- `allowed-tools` frontmatter that pre-approves tools
- shell-command syntax in a skill or command

Whatever runs or takes effect does so where the member's session runs, possibly the member's own computer. Some can still send data elsewhere, for instance a hook that posts to a URL.